**Hardcoded paths and unquoted variables**

Hardcoded paths and unquoted variables are two anti-patterns named in the plugin-dev plugin-settings reference for Claude Code plugin scripts. On paths, a plugin should point to its settings file with a relative path, not an absolute one inside a particular user's home directory. On variables, shell expansions should be put in double quotes.

```bash
# GOOD
FILE=".claude/my-plugin.local.md"

# BAD
echo $VALUE

# GOOD
echo "$VALUE"
```